While testing a staff directory tool, Ben, a QA engineer at a hotel group, sends a one-letter search term. The log line at the top of the tool's handler never prints, and he suspects the call was lost. It was stopped on purpose: in v2 of the MCP TypeScript SDK, arguments are checked against the tool's `inputSchema` before the handler runs, and arguments that fail validation never reach the handler.

The field he tested requires at least two characters, as in the mcp-builder skill's Node/TypeScript v2 guide:

```typescript
query: z.string().min(2).max(200).describe("Text to match against user names and emails")
```

Instead of search results, the client gets a result marked `isError: true`, with text such as:

```
Input validation error: Invalid arguments for tool example_search_users: query: Too small: expected string to have >=2 characters
```

The message names the tool, the argument and the rule that was broken.